"Unexpected token at position 0" is the error Tomasz gets from his CAD plugin, which asks Claude to describe a drawing's parts list. The plugin uses a bare HTTP client, and he passes the streamed body straight to a JSON parser.

The body is not one JSON document. When the Claude API streams over raw HTTP, without an SDK, it returns Server-Sent Events (SSE). Each event is a pair of lines: an `event:` line with the name, then a `data:` line with JSON.

```
event: content_block_stop
data: {"type":"content_block_stop","index":0}

event: message_stop
data: {"type":"message_stop"}
```

The plugin should read the response line by line and parse only what follows `data:`. The JSON's `type` matches the name on the `event:` line, so Tomasz can dispatch on either one.